Three failures are on the whiteboard of a team building a community garden plot manager: the plot database crashes mid-lookup, Claude asks for a lookup without a plot number, and a web search for planting dates drops its connection. The team wants to know which ones its code must flag.

On the Claude API, the first two involve a client tool, meaning one that the team's own code runs. Both get a `tool_result` block with `is_error` set to `true`, because the flag covers a tool that throws during execution and also a call from Claude that was invalid:

```json
{
  "type": "tool_result",
  "tool_use_id": "toolu_01",
  "content": "Error: Missing required 'plot_number' parameter",
  "is_error": true
}
```

The third involves a server tool, which Claude runs internally. Developers never send `is_error` results for server tools; the API returns that error inside the tool's own result block.